**How do I set an upper bound on how long one wait can be?**

Some of my builds are quick and others take hours. Is there a setting on the Claude Messages API's wait tool for the longest pause, and what units does it take?

Use `max_wait_seconds` on the wait tool's entry in `tools`. It's optional, and it states the longest that a single wait can last, as an integer number of seconds. Valid values run from `1` to `86400`. This entry sets 600 seconds:

```json
{ "type": "wait_20261101", "name": "wait", "max_wait_seconds": 600 }
```

The wait tool belongs to async tools, available on Claude Opus 4.8 and newer models, and Claude calls it to wait for a running call's result. The API passes your value on to Claude without enforcing it, so the timer has to live in your application.